**Q: Our fallback logic retries a conversation on another Claude model, sometimes on another cloud platform. I was about to write a filter that cleans up thinking blocks the new model might not understand. Needed?**

Skip the filter. Thinking blocks, which come from the reasoning that Claude does before it answers, can go to another model or another platform, and you should pass them along unchanged. If the receiving model can't read a block, the API drops it and doesn't bill you for it. Keep one consequence in mind: a dropped block isn't available to that model, so whether the earlier reasoning carries over depends on which switch you make.